A developer building a help desk for a hotel booking site asked Claude what each guest message was about, without stating a format. The replies were hard to drop into the dashboard, which has one column for a short description and one for a category.

A ticket classification prompt for the Claude API fixes the shape of the answer. It carries the text of the support request and asks for two things in order: a one-sentence summary inside `<summary>` tags, then the classification label inside `<intent>` tags. The output looks like this:

```
<summary>The user seeks information in order to leave positive feedback.</summary>
<intent>Support, Feedback, Complaint</intent>
```

The prompt can end with a reminder about the order and about adding nothing else:

```
Remember to always include your one-sentence summary before your intent output. The summary should be enclosed in <summary> tags and the intent in <intent> tags. Return only the summary and the intent.
```